A developer at an online furniture store is building an internal operations dashboard. One panel should show what has been happening across the company's Claude Platform organization. So far she has pieced that picture together from teammates' chat messages.

The Compliance API suits this panel, because it retrieves audit and activity data for an organization.

Her choice of credential affects how much she can fetch. The dashboard already holds a Console Admin API key, the kind that starts with `sk-ant-admin...` and that only organization members with the admin role can provision. That key works for Admin API tasks such as listing members, but a Console Admin API key reaches only part of the Compliance API. Before designing the panel, she should compare the Compliance API's key types against the data she wants, instead of assuming that her existing key covers every endpoint.